**`restart: unless-stopped` on the tunnel services**

`restart: unless-stopped` is the restart policy of `cloudflared` and `mcp-proxy`, two services in the reference compose file for MCP tunnels on Claude Platform (research preview). Both also set `stop_grace_period` to 30 seconds. Their `logging` options bound log output with a `max-size` of `"10m"` and a `max-file` of `"3"`. The block below appears in each of the two service definitions.

```yaml
restart: unless-stopped
stop_grace_period: 30s
logging:
  options:
    max-size: "10m"
    max-file: "3"
```